A technical writer has an agent on the Claude API work through a stack of product manuals. Late in the session it handles details from the first manual poorly, and he suspects that the manual was silently deleted. With no context management configured, it was not. A document read early remains in the context window, the body of tokens the model attends to on each turn, but it ends up behind hundreds of thousands of tokens of later tool results, reasoning and notes. There it competes with everything else for attention. In the baseline run of the Claude Cookbook's context engineering notebook (March 20, 2026), the review read on turn 1 was still present when context reached 335,279 tokens. To thin the pile, he can use tool-result clearing, which drops old re-fetchable results, or compaction, which distills the window into a high-fidelity summary.